**Authenticating Get Session Resource on Google Cloud (Anthropic managed)**

The Google Cloud (Anthropic managed) curl example for Get Session Resource, a Managed Agents beta endpoint of the Claude API, authenticates with a gcloud access token sent as a Bearer token. It also sends the version and beta headers:

```bash
curl https://claude.googleapis.com/v1/projects/$ANTHROPIC_GOOGLE_CLOUD_PROJECT/locations/global/workspaces/$ANTHROPIC_GOOGLE_CLOUD_WORKSPACE_ID/invoke/v1/sessions/$SESSION_ID/resources/$RESOURCE_ID \
    -H 'anthropic-version: 2026-10-21' \
    -H 'anthropic-beta: managed-agents-2026-04-01' \
    -H "Authorization: Bearer $(gcloud auth application-default print-access-token)"
```

The token is the output of the `gcloud` command inside `$(...)`.